**Which Claude plans let a team work from one project**

A group that wants its members to chat with Claude using identical background documents, identical directions and the knowledge built up over time needs project sharing. A project is Claude's workspace for one stream of work, and sharing it with colleagues is a feature of the Team and Enterprise plans. Together these two plans go by the name Claude for Work.